Claude Opus 4.6 is outside the set of models with fast mode, the faster inference option selected by `speed: "fast"`. Sending it that setting together with the `fast-mode-2026-02-01` beta header does not fail, though. The call completes at standard speed, and `usage.speed` in the response reads `"standard"`. One platform differs: Claude Models on Google Cloud (Anthropic managed) returns a `400` error for the request whether or not the header is attached.